**The index in the "bound to a different conversation" error didn't match my array, so I assume `path` in `input_transformations` is just as unreliable. Right?**

No, `path` can be trusted as an index into your request. In each entry of `input_transformations`, which the Claude API returns with the `thinking-binding-controls-2026-08-01` beta header, `path` always gives the thinking block's place as you sent it. `messages.1.content.0` is the block at index 0 of the message at index 1.

The 400 error counts differently. It treats a `role: "system"` message, or a second consecutive message of the same role, as part of the message before it, so the position it names can be lower than your array index. `path` counts every message separately.